**Q: I picked my sections in the policy-starter skill (ai-governance-legal plugin, Anthropic's claude-for-legal repository) and expected the AI policy draft next. What else does it need from me, and why?**

The skill has Claude ask for two more inputs before drafting. The first is the audience, meaning who will read the policy: all staff, the legal team only, attorneys plus staff, or a case where a client-facing version is also needed. That answer drives the tone and the glossary. The second is the deployment context, with four options: a law firm, in-house legal at a company (where the skill also asks whether the policy covers legal or the whole company), legal aid or a clinic, or government. That answer drives which published model policies are searched.